The oauth skill of the Zoom plugin for Claude (`partner-built/zoom-plugin` in anthropics/knowledge-work-plugins) lists four official Zoom sample repositories on GitHub as references for implementation details. They are zoom/oauth-sample-app, zoom/server-to-server-oauth-token, zoom/server-to-server-oauth-starter-api and zoom/user-level-oauth-starter. The list appears in the skill's PKCE example file, `examples/pkce-implementation.md`, under the label "Official sample repositories".